At a translation agency, a Python developer has Claude turn client requests into job tickets. She wants to read the exact schema that leaves her machine and reword one field description first, and she has been thinking about intercepting the outgoing request to do it.

No interception is needed. For structured outputs, which make Claude's response follow a JSON schema, the Python SDK offers two routes that differ in who sends. `client.messages.parse()` sends the transformed schema itself. `transform_schema()`, from the `anthropic` package, moves constraints the Claude API doesn't support into field descriptions and simply returns the result. That leaves room for edits:

```python
from anthropic import transform_schema

schema = transform_schema(JobTicket)  # a Pydantic model or a raw JSON schema
print(schema)                         # inspect, then edit as needed
```

Once satisfied, she passes `output_config={"format": {"type": "json_schema", "schema": schema}}` to `client.messages.create()`.